**Porting note: taking a media-generation job to a cloud platform**

A job renders short audio clips and charts with the code execution tool, then downloads them through the Files API. It runs on the Claude API with a Developer API key, and the team is weighing Claude Platform on AWS against Claude Models on Google Cloud (Anthropic managed). The Files API is stable on all three. Two things the job relies on are tied to how requests are made.

**The record of file requests.** Today the team reads the Activity Feed of the Compliance API, which logs uploads, content downloads and deletions made from a Developer API key, a CLI sign-in or the Claude Console. After the move, the place to look changes:

- *Claude Platform on AWS:* turn on AWS CloudTrail data events.
- *Claude Models on Google Cloud (Anthropic managed):* turn on Data Access logs in Cloud Audit Logs. They can miss Claude Console actions, so a team that also works with files in the Console keeps the Compliance API on and consults the Activity Feed for those.

Wherever the Activity Feed remains in use, its gaps remain as well. It holds no entries for listing files or retrieving file metadata. It also holds nothing for any period in which the Compliance API was off, and those records cannot be recovered later, so the Compliance API has to be on before the team counts on the feed.

**Content Credentials.** On the Claude API, supported image, video and audio files that Claude produces with the code execution tool, skill-created files among them, carry signed C2PA Content Credentials when downloaded. That behavior is stated for the Claude API, so the team should confirm what its target platform does before depending on it there.